**Q: I've done acquisitions for years, and I assumed the deal-review part of CREparser Deal Review just abstracts leases. Is that all it covers?**

Lease abstraction is only one of its tasks. The deal-review component of the CREparser Deal Review plugin, listed in the Claude marketplace, reviews commercial real estate deal documents using the `cre_*` tools. Its description includes abstracting loan agreements as well as leases, reviewing rent rolls and tying them out against the leases, and checking T12 operating statements. The tie-out means comparing the rent roll against the leases themselves. The deal-review component ships together with the plugin's other component, Creparser Deals, which connects to mcp.creparser.com.